A parent manages two accounts on the same school lunch website, one for each child. He would like Claude to top up a balance in the browser, but he worries that it will sign in to the wrong account.

1Password for Claude gives him control at that moment. When Claude reaches a login page during a task, it requests the credential from 1Password instead of asking him to type it. 1Password shows exactly which vault item Claude is requesting. In a single prompt he can approve the request, swap in a different login, or deny it, and he confirms his choice with biometrics. 1Password then fills the approved login directly on the page.

The feature is in beta for paid plans (Pro, Max, Ultra, Team, Enterprise), uses Claude Desktop on macOS, and requires Claude in Chrome.